# Design note: hardening the MCP Registry publish job in an open-source repository

**Context.** Our public repository accepts pull requests from forks and publishes its MCP server to the MCP Registry (in preview) through GitHub Actions. The publish job handles a registry credential, so this note records who can reach it.

**Baseline.** GitHub's defaults already keep outsiders away: a fork's pull request receives no secrets and cannot push branches. Two configurations would undo that, and we rule out both.

- We never publish from a `pull_request_target` workflow that checks out PR-head code. That trigger exposes secrets in the base-repo context, where an untrusted fork could exfiltrate the token. Environment branch rules give no cover here because the ref remains the base branch, and required reviewers are the only environment control that helps.
- We avoid self-hosted runners for this job, since fork PRs on public repositories may be able to schedule work onto them.

**Controls for repository writers.** We adopt all three recommended layers, each stronger than the one before it. The token becomes an Environment secret and is not kept at repository or organization level. A deployment branch rule confines the environment to the default branch and release tags, and required pull request reviews guard that branch, so only reviewed, maintainer-approved code gets near the token. The strongest layer is a required reviewer on the environment, which pauses every publish for explicit human approval.

**Tooling.** The job runs on `v*` tag pushes and pins its publisher:

```yaml
    env:
      MCP_PUBLISHER_VERSION: v1.8.1
```

It verifies the `mcp-publisher` archive against the Sigstore bundle with `cosign verify-blob` before unpacking. Upgrades change this variable deliberately and do not return to the mutable `releases/latest` URL.